**Why wait for the last few cases? My Claude eval round is at 46 of 60 and the change looks like a regression, so I'd like to call it.**

An unfinished batch can mislead you in either direction. In the `/claude-api hillclimb` loop, a partial read may show a loss that turns into a gain, or the reverse, once the remaining cases finish. For that reason a round's score is reported only after every case has landed.

If you truly have to share a figure while the run is still going, flag it as `N/total`, which here would be `46/60`, so that nobody mistakes it for the round's result. Hold the verdict on the regression until all 60 cases are in.